A developer of a contract-review tool sends a large cached prompt with each request. When a refused request moves to a second model, she expects to pay for writing that cache again, and she is hunting for a setting or claim step to offset the cost.

With server-side fallback, the beta Claude API feature (header `server-side-fallback-2026-07-01`) that retries refused requests on another model, the API applies fallback credit for her. The credit is visible on the fallback attempt's entry in `usage.iterations`, where it appears as cache reads in place of cache writes. She compares `cache_read_input_tokens` with `cache_creation_input_tokens` on the `fallback_message` entry.

Her budget should allow for two limits. The credit can be zero. A turn served by sticky routing, which skips the first model on later turns when `fallbacks` is kept, gets no fallback credit.